**Q: I'm sketching an architecture diagram for our iPad app, and I'm not sure how many boxes go between the app and Claude. We use the Claude for Foundation Models Swift package. Should there be an Apple box in the middle?**

Leave the Apple box out. With Claude for Foundation Models (beta, targeting the OS 27 betas), the request travels from your app straight to the Claude API. Apple's Foundation Models framework supplies the session API that your Swift code calls, but Apple is not part of the request path, and it sees neither the prompts you send nor the responses Claude returns. You would draw an intermediate box only if you choose to route requests through a proxy on your own back end with the `.proxied` auth mode.